**Lab exercise: port four C# fragments to v13 of the Claude SDK**

Version 13.0.0 of the `Anthropic` package is the first C# release on Claude API version `2026-10-21`. In it, a `required` property that could hold only one value loses its single-member enum and becomes a `JsonElement` that the constructor sets. Port each v12 item, then check the solutions.

**Tasks**

```csharp
// 1
new BetaManagedAgentsTextBlock
{
    Type = BetaManagedAgentsTextBlockType.Text,
    Text = "Hello Claude!",
};

// 2
if (message.Type.Value() == BetaManagedAgentsAgentMessageEventType.AgentMessage) { }
```

3. Create a `BetaManagedAgentsAlwaysAllowPolicy`, which has no required property left in v13.
4. Fix two variables declared as `BetaManagedAgentsBashToolConfigParamsType` and `BetaPackagesType`.

**Solutions**

```csharp
// 1: either form
new BetaManagedAgentsTextBlock { Text = "Hello Claude!" };
new BetaManagedAgentsTextBlock("Hello Claude!");

// 2
if (message.Type.GetString() == "agent.message") { }

// 3
new BetaManagedAgentsAlwaysAllowPolicy();
```

The second form in task 1 exists because a class that is down to one required property gains a constructor for it. Task 2 reads the string out of the `JsonElement`. If the goal is to tell the variants of a union apart, the `TryPick*`, `Switch`, and `Match` methods do that exactly as they did in v12.

Task 4 is the exception. Those two enums belong to optional properties, which keep an enum in v13, as `BetaManagedAgentsGlobToolConfigParams.Type` does. Redeclare the variables as `Anthropic.Models.Beta.Agents.Type` and `Anthropic.Models.Beta.Environments.Type`, in that order.

To find similar work in your own project, look at `Type` properties under `Anthropic.Models.Beta`. Nearly all removed enums were in `Agents`, `DeploymentRuns`, `Deployments`, `Dreams`, `Environments`, `MemoryStores`, `Sessions`, `UserProfiles`, and `Vaults`.